Discernment means critically evaluating AI's work. It is one of the four competencies of the 4D Framework for AI Fluency, along with Delegation, Description and Diligence. The framework pairs Discernment with Description, which is how you communicate effectively with AI systems, to form the Description-Discernment loop. That loop guides effective day-to-day interactions with AI.